Session start errors in Claude Tag are the messages Claude posts in a Slack thread before any work on the request has begun. They fall into two groups. Some are transient and clear on a retry, such as the message that the session container never connected. The rest point to capacity or to the configuration of the environment the session runs on, such as a setup script that exited with an error or a pinned environment that isn't set up.